**Question:** If I turn on SSH and WSL cleanup in Claude Desktop on third-party (3P), when do sessions actually disappear? And pinning protects a session, right?

**Answer:** Pinning doesn't protect it. With `codeSessionRetentionIncludeSshAndWsl` set to `true` (Claude Desktop 18.19841.0 or later), the app deletes an SSH or WSL Code session, pinned or not, along with its own copy of the conversation on the user's device. That happens once the session has been idle for the `codeSessionRetentionDays` period plus 7 days, unless something such as a known background command delays it. Plan for the rollout itself: sessions that have already been idle that long are removed at the app's first pass after the key arrives on the device, which can be within minutes. Users aren't warned, and the app can't restore the session.